**Q: Our team has negotiated only a few DPAs. Will the claude-for-legal privacy plugin fill our playbook with generic terms?**

The privacy-legal plugin's cold-start-interview skill tells Claude not to write a data processing agreement (DPA) playbook from generic positions. The playbook is the part of the practice profile that records what your team will and won't agree to in a DPA. If your team hasn't negotiated many DPAs, Claude is to say so in the config CLAUDE.md, the file that holds the profile, with this note:

```
[POSITIONS UNTESTED — this team hasn't negotiated many DPAs yet. Treat as starting points, not settled positions.]
```

The marker tells anyone reading the profile that the positions are starting points and have not been settled.